**Does the Issuer have to be reachable from Claude?**

*Our issuer is `https://sso.example.corp:8443`, which only resolves inside our network. For an MCP tunnel connector in Claude Enterprise, I assume I need to swap it for a tunnel hostname in the Tunnel OAuth configuration form, right?*

No, enter the internal value. The **Issuer** field of Tunnel OAuth configuration (the connector setting that holds the OAuth URLs) expects the `https://` issuer identifier that appears in your authorization server's metadata and in its tokens. Claude never opens a connection to that address. It only uses the value for validation, so an internal hostname is fine. In your case, `https://sso.example.corp:8443` is the right entry.